**Q: How must users sign in to Claude Desktop itself for `oauth.enterpriseManaged` to work on a managed MCP server?**

**Auto-connect with your identity provider** (Claude Desktop 20.10192.0 or later) depends on the app's own sign-in, which needs `openid`, `profile`, `email`, and `offline_access` in `scopes`. Two configurations qualify:

- **`inferenceIdpOidc`**: set `bearerTokenType` to `access_token`. After this change, your gateway receives the user's access token where it used to receive the ID token, so prepare the gateway before you roll it out.
- **`bootstrapOidc`**: give it a `clientId` of its own. Don't reuse the one in `inferenceIdpOidc`.

Once all devices have these settings, you let that client request access to the connector's service at your identity provider.